A team builds a tool that drafts product descriptions through the Messages API, and its organization uses zero data retention. The developers want to read prompts and replies in their traces but assume that exporting text is ruled out, so they debug from token counts alone.

They can turn on Full content, the OpenTelemetry content mode for the Claude API in which spans, the steps of a trace, include model prompts and responses. It remains available with zero data retention. For Messages API requests, the Claude API keeps the exported content only in memory, and only until it has delivered that content to the destination.

The situation differs if they later move the tool to Claude Managed Agents. That product isn't eligible for zero data retention, and using OpenTelemetry leaves its data retention unchanged.